A museum's digital archivist, Léon, has three chores he hopes software can ease. He wants to sort visitor comments by topic, have questions answered with the help of the museum's own catalog, and shorten long exhibition reports. In the Claude Cookbooks, Anthropic's repository of code and guides for building with Claude, the category called Capabilities has one recipe for each need. Classification, in `capabilities/classification`, explores techniques for classifying text and data with Claude, which suits the comments. Retrieval Augmented Generation, in `capabilities/retrieval_augmented_generation`, teaches how to enhance Claude's responses with external knowledge, which is what the catalog would be. Summarization, in `capabilities/summarization`, covers techniques for effective text summarization with Claude, which fits the reports. These three recipes make up the whole Capabilities list in the README.